Nonprofits that want to learn how to apply to host an AI-trained fellow, what Anthropic and its partner CodePath will provide, and what is expected of hosts can watch an Anthropic walkthrough on demand. It also has an open Q&A for questions about hosting, projects, and applications. The webinar is titled "Claude Corps: How to Become a Host Organization".